The review-patterns skill in Review Replies for Etsy, a Claude marketplace plugin, summarizes a seller's Etsy reviews. Its summary covers what buyers praise, what they complain about, and what to fix in the listing or packing. The plugin's listing recommends it for times when a seller asks what customers say, wants review insights, or wants to know the common complaints.